A freelance developer named Tomás is drafting the permission list for an app that manages a hotel group's locations in Zoom Phone. He copied the short, plain form that he used for user profiles, wrote `phone:read:site`, and wonders whether that form exists for locations too.

It doesn't appear in the granular OAuth scopes reference of the Zoom plugin in Anthropic's knowledge-work-plugins repository (`skills/oauth/references/granular-scopes.md`). A granular scope is the permission string listed for a Zoom API endpoint. Every endpoint in the Zoom Phone Sites table lists exactly two: one ending in `:admin` and one ending in `:master`. No Sites endpoint has an unsuffixed scope, whether it concerns sites, site settings or customized outbound caller ID numbers.

For "Get phone site details", Tomás therefore picks one of these:

```
phone:read:site:admin
phone:read:site:master
```